Before disconnecting a Slack workspace or removing a channel from Claude Tag, a Claude Enterprise organization should export the transcripts it must keep, since both actions delete them (apart from what a channel removal leaves). Disconnecting an Enterprise Grid, deleting the channel in Slack, or uninstalling the Slack app from a workspace also triggers deletion, whereas removing an Enterprise Grid's organization-wide installation does not. No default retention period applies to these Compliance API records, the Claude Tag session transcripts.